`anthropic[bedrock]` is what pip installs to give the Anthropic Python SDK its Amazon Bedrock support. For the `bedrock-runtime` endpoint, the command carries an upper bound:

```bash
pip install -U "anthropic[bedrock]<2"
```

The `<2` constraint keeps the SDK on the last major version before API version `2026-10-21`. Claude models numbered 4.6 or lower don't support that API version on Bedrock.